"The helper finished five minutes ago, so how does the boss find out?" asks a developer building a coding agent that adds translations to a language-learning app. Claude Fable 5.1 is the lead agent, and the tool that launches a subagent (a helper agent) now returns right away, so its response cannot carry the finished work.

The result goes back through the conversation. Once a subagent's result is ready, the harness, meaning the developer's own agent loop, passes it to the lead in a later `user` message. This applies to each subagent the lead starts. Together with the immediately returning launch tool and a separate tool for waiting on a result, it lets Claude Fable 5.1 keep working during delegation, which on coding tasks lowers average time to completion at similar quality, token usage, and cost.